# What an LLM gateway must support for Claude Desktop on 3P

Claude Desktop on 3P (third-party) relies on Claude Code for its sessions. Conversations in both the Claude tab and the Code tab run on Claude Code, and Claude Code sends their requests to the organization's LLM gateway, which passes them on to the model provider. The gateway's behavior therefore affects what users experience in both tabs, and an administrator should check it against each gateway requirement before rolling Claude Desktop out.

The requirements differ in how far their effects reach. The broadest is the API itself: the gateway must implement the Messages API, and every session depends on that.

Three requirements concern particular groups of models:

- **The 1M context header value.** The gateway must accept it. It matters for models that the administrator marks as supporting 1M tokens.
- **The per-turn control header value.** The gateway must accept this one too. It affects messages on newer models, such as Claude Sonnet 5.5.
- **Request content.** The gateway must forward it unchanged, which affects models with preserved thinking. On those models, the provider ties each thinking block to the `system`, `tools`, and `messages` content that came before it.

Two more requirements concern features. The gateway must pass the Auto mode review through. Auto mode depends on this, and so does the review of shell commands in **Manual** mode.

The gateway must also accept the tool search headers and fields. Their direct effect is on MCP tool search, but the status code of a refusal determines how far the problem spreads. If the gateway refuses them with a status other than 400 or 422, every message is affected.